**We run separate environments and want an automated release pipeline. Am I right that Claude's AWS Serverless plugin helps with that, and not only with writing functions?**

That's correct. According to its Claude marketplace listing, the AWS Serverless plugin supports multi-environment deployments and CI/CD pipeline setup, which are the two things you're asking about. The listing names two more kinds of work alongside them. Project scaffolding, meaning generating the starting structure of a new application, is supported with SAM CLI and with CDK. Event-driven architecture design is supported as well. Together those four capabilities run from the first project layout, through the design of how events flow, to getting the application released across several environments.